**Glossary: workspace limit terms on Claude Platform**

**Workspace.** A division of an organization's Claude API usage, used to separate projects, environments or teams while billing and administration stay centralized.

**Organization limits.** The limits that apply to the whole organization. They are always enforced, whatever the individual workspaces are set to.

**Workspace limit.** A custom cap placed on one workspace to guard against overuse and to keep resources fairly shared. It comes in two kinds, a spend limit and a rate limit. Either kind works in one direction only: it can hold the workspace under the organization's limits, and it has no power to lift them.

**Spend limit.** The kind of workspace limit that caps what a workspace spends in a month. The default workspace has no spend limit option on Claude Platform on AWS or on Claude Models on Google Cloud (Anthropic managed), and on the default workspace a spend limit might not count or stop some usage, such as Claude Managed Agents sessions.

**Rate limit.** The kind of workspace limit that restricts throughput. Three quantities can be restricted:

- requests per minute
- input tokens per minute
- output tokens per minute

In the Claude Console the values are edited beside a model. Go to the Rate limits page at `platform.claude.com/spending/rate-limits`, choose the workspace from the **Workspace** dropdown menu, find the model, and click **Edit** next to it.

**Unset limit.** The state of a workspace that nobody has configured. Such a workspace is still bounded, because its limits match the organization's. A newly created development workspace therefore has the same ceiling as production until someone lowers it.